**Help me picture the math. If two claude.ai projects share a cost code but belong to different teams, how does a Claude Enterprise report total them?**

It depends on the tag key, meaning the category, that the report is grouped by. With project tags (beta), a project can be tagged under several tag keys, with one value for each. Take three projects:

| Project | `cost_code` | `team` |
|---|---|---|
| Market analysis | `CC-4410` | `research` |
| Contract review | `CC-4410` | `legal` |
| Hiring plans | `CC-2075` | `people` |

A report grouped by `cost_code` shows two totals. Market analysis and Contract review add up under `CC-4410`, even though their `team` values differ. Hiring plans makes up the `CC-2075` total by itself.